# OpenShell drivers and the claude-quickstarts sandbox demo: a comparison

NVIDIA OpenShell is an open source (Apache 2.0) runtime for agents that confines file and network access to what a policy allows. Anthropic's claude-quickstarts repository includes a demo that runs Claude Managed Agents sessions in OpenShell sandboxes on hardware the operator controls. Its README names three OpenShell drivers and says where the demo stands with each.

| Driver | Has the demo been run on it? | What the README notes |
|---|---|---|
| Docker | Yes, and only here | Sandboxes are containers on the gateway's own host |
| Kubernetes | No; needs changes to the demo | Working directory is `/sandbox`; a cluster pulls the image from a registry |
| MicroVM | No; needs changes to the demo | Working directory is `/sandbox` |

The gateway is the OpenShell service that creates sandboxes and stores their policies and logs. Under the Docker driver, the containers run on the same machine as that service.

The Kubernetes and MicroVM drivers share one departure: they start in `/sandbox` and do not take the image's `WORKDIR` as the working directory. The demo's image provides `/workspace`, and its sandboxes can write files only under `/workspace` and `/tmp`. Image delivery is the second departure, because a cluster gets the image from a registry.

Setup mistakes have a lasting effect in this demo. The host script `on-work.sh` creates or restarts the sandbox for each work item that `ant beta:worker poll` claims. A missing gateway, an image the gateway cannot find, or a policy that OpenShell rejects makes the script exit non-zero. The poller then stops that work item, and no retry follows.